**Q4 report has no gross margin numbers or summary**

In the Claude Cookbook's "Using Haiku as a sub-agent", the prompt requests gross margin and a 3–5 sentence summary. Where are they in the Q4 sample?

**Answer:** They're missing because the report ends early. The Python recipe makes each Claude Haiku 5.5 extraction call like this, with `MODEL_NAME = "claude-haiku-5-5"`:

```python
response = client.messages.create(model=MODEL_NAME, max_tokens=2048, messages=messages)
```

In the sample run with `max_tokens=2048`, the Q4 FY23 text breaks off just after the Gross Margin Analysis heading in section 6, Supplementary Context. Its last words are "Q4 FY23 vs. Q4 FY22 (Three Months", followed directly by the closing `</info>` tag. Neither the margin figures nor the closing summary appear, so check how each report ends when you run the recipe.